Pottery students describe a glaze problem to a studio app, mix a test batch, and come back to the same chat about twenty-five minutes later. Behind the app, a fast model consults a stronger one. The developer wants the stronger model's cached prompt to outlast that gap and first reached for a 30-minute setting.

The Claude API advisor tool (beta) has no such value. The `ttl` (time to live) in its `caching` field is either `"5m"` or `"1h"`, and the default is `"5m"`. Each call to the advisor, the stronger model, writes a cache entry at that TTL so that later calls in the conversation read the stable prefix. A twenty-five-minute pause calls for the hour:

```json
{
  "type": "advisor_20260301",
  "name": "advisor",
  "model": "claude-opus-5-5",
  "caching": {"type": "ephemeral", "ttl": "1h"}
}
```

Without the `caching` field, the advisor's prompt isn't cached at all.